**The Device Line Keys tag of the Zoom Phone API**

Device Line Keys is a small tag, or endpoint group, in the Zoom Phone API, with two operations on a single path that identifies the device by `{deviceId}`. GET returns the device's line keys information. PATCH batch-updates device line key positions. The Phone reference in the partner-built Zoom plugin of Anthropic's knowledge-work-plugins repository gives these operation IDs:

```
GET   /phone/devices/{deviceId}/line_keys   listDeviceLineKeySetting
PATCH /phone/devices/{deviceId}/line_keys   batchUpdateDeviceLineKeySetting
```